A video-production agent starts two slow jobs, a render and a transcription. The transcription finishes first, and the editor wants to hear about it while the render continues. The update sometimes never shows up.

With async tools on the Claude Messages API, each slow call gets a `status: "running"` result, and the outcome follows later. Claude can report on one call and then call `wait`, the tool it uses to pause for a result, for the other. That makes the report text before a tool call. On some models such text can arrive as a `thinking` block, which is empty at the default `thinking.display`.

An application that has to show these reports should give Claude a tool that sends the user a message, such as `send_to_user`. Claude calls it with the transcription report, and the application displays it. The pattern isn't specific to one model.